**Q: I pictured my session's main agent reading every sub-agent result and deciding the next move during a Claude Managed Agents workflow run. Is that accurate?**

That isn't how control flows. During a workflow run in Claude Managed Agents (beta), each agent's result goes to the workflow program, not to the agent that the session runs. The workflow is the program that the session's agent wrote, and it takes the next step by itself: it determines which agents run next and writes their prompts. When three agents finish reading contracts, for example, the program receives their results and sets up the agent that follows.